Three regular expressions and a retry loop sit between Claude and the room-status board of a hotel housekeeping app. The developer wrote them to dig JSON out of replies and to ask again whenever a key came back under another name. What she wants is an answer whose shape she can count on.

Structured outputs, a stable Claude Platform feature, address this. She sends a JSON schema, a description of the expected fields and their types, as part of the request, and Claude's response follows it. In the Python SDK, with a supported model such as `claude-sonnet-5-5`, a Pydantic class can describe the shape:

```python
from pydantic import BaseModel

client = Anthropic()

class RoomStatus(BaseModel):
    room: str
    state: str

response = client.messages.parse(
    model="claude-sonnet-5-5",
    max_tokens=1024,
    output_format=RoomStatus,
    messages=[{"role": "user", "content": "Room 412 was cleaned and inspected."}],
)
print(response.parsed_output)
```